# Comparison: VSDK_CloudRecording and VSDK_RTMSDemo

The Zoom plugin's samples reference, found in `partner-built/zoom-plugin` in the `anthropics/knowledge-work-plugins` repository, files exactly two Zoom Video SDK Windows samples under "Recording & Streaming".

## Where they differ

`VSDK_CloudRecording` demonstrates Zoom cloud recording. `VSDK_RTMSDemo` has its feature listed in the reference as "Real-time messaging service".

## What they have in common

**Toolchain.** The prerequisites for building the samples are Visual Studio 2019 or 2022, Windows SDK version 10.0.19041.0 or newer, and a Marketplace download of the Zoom Video SDK.

**Build procedure.** After opening the `.sln` solution file, the developer selects x64 as the platform and Release as the configuration, then builds with Ctrl+Shift+B. The last step is copying the SDK DLLs to the output directory.

**Startup code.** The reference says that all samples follow one initialization pattern, in which the domain is `https://zoom.us` and the raw video data memory mode is the heap option:

```cpp
IZoomVideoSDK* sdk = CreateZoomVideoSDKObj();
ZoomVideoSDKInitParams params;
params.domain = L"https://zoom.us";
params.videoRawDataMemoryMode = ZoomVideoSDKRawDataMemoryModeHeap;
sdk->initialize(params);
```

**Message handling.** It also says that all samples include a Windows message loop. While `g_exit` is false, `PeekMessage` is called with `PM_REMOVE`, each retrieved message is translated and dispatched, and `Sleep(10)` closes the pass:

```cpp
while (!g_exit) {
    MSG msg;
    while (PeekMessage(&msg, NULL, 0, 0, PM_REMOVE)) {
        TranslateMessage(&msg);
        DispatchMessage(&msg);
    }
    Sleep(10);
}
```